An empty-string credential variable, written `VAR=""`, is still an exported variable, and the Anthropic SDK may not skip it. Empty values can win their precedence slot, after which authentication fails with an empty credential. This matters in Workload Identity Federation setups where an API key has to be taken out of the way. Remove the variable entirely:

```bash
unset ANTHROPIC_API_KEY
```